# Design note: storing Claude Compliance API activities in one table

**Goal.** An internal reporting tool keeps activities from the Claude Compliance API endpoint `GET /v1/compliance/activities` in a single table, with shared columns and one JSON column for the details of each type.

**Shared columns.** Claude project activities and RBAC (role-based access control) role activities have the same envelope. The `actor` is always included but comes in several shapes, such as APIActor, UserActor or UnauthenticatedUserActor, so it is stored as JSON. The fields `type`, `id`, `created_at`, `organization_id` and `organization_uuid` are optional, and the two organization fields can be null. All five columns therefore accept empty values.

**Details by type.** The first release handles four types.

- `claude_project_reported` means that a Claude project was reported. Its detail is `claude_project_id`, a tagged ID such as "claude_proj_01HX...".
- `rbac_role_assigned` means that an admin assigned a custom role to a principal, the entity receiving the role. The tool stores `role_id`, `principal_id` (the tagged ID of the principal) and `principal_type`. Reports must not assume a person, since `principal_type` can be account, group, or service_account.
- `rbac_role_permission_removed` means that a permission was removed from a custom role. It carries `role_id`, `action`, `resource_id` and `resource_type`.
- `claude_pubsec_identity_configured` means that the SAML identity provider (IdP) configuration was updated for a public sector organization. Two booleans are required, `idp_saml_config_updated` and `magic_link_toggled`. A third boolean, `magic_link_enabled`, is optional and nullable, so the tool keeps a missing or null value distinct from `false`.

**Ingestion.** The loader continues paging until `has_more` is `false`, because a page may contain fewer than `limit` activities while more remain.